**Hi! I'm moving from Claude Sonnet 5 to Claude Sonnet 5.5 and trying to understand how Anthropic tested the new one on coding. What was the setup?**

On September 24, 2026, Anthropic ran Claude Sonnet 5.5 four times on its subset of SWE-bench Pro, a benchmark of software engineering tasks: twice at `high` effort, which is the model's default, and twice at `medium`. Those runs used a pre-release build of the model.

Each turn was capped at 16,384 tokens, and no Claude Sonnet 5.5 attempt was cut off by that cap. Results are counted over 478 problems. The Claude Sonnet 5 figures shown beside them come from August 2026 runs, counted over the same 478 problems, so both versions share a problem set.